**Our approval workflow attached a Claude Tag bundle to the support channel. What's a quick way to see whether the team really got the tools?**

Ask Claude in Slack. Start a new thread in that channel and send:

```
@Claude what can you access from this channel?
```

That question checks the result of attaching the bundle, which is the set of things such as credentials and domain entries that you prepared for Claude. To confirm the attachment from your own systems as well, `GET /bundles/{bundle_id}/targets` in the Claude Tag API lists the channels and workspaces that a bundle is attached to. That API is in beta and available to organizations on a Claude Enterprise plan.